Dr. Okafor's clinic network has a Claude organization that is already HIPAA-ready. The IT lead, Sam, wants to bring it under the same top-level oversight as the network's other Claude organizations and asks whether that status keeps it out.

It doesn't. With the general availability of Claude's centralized management, HIPAA-ready organizations can now enroll. There is one condition: the organization's Primary Owner has to approve. Sam needs that approval for the HIPAA-ready organization to enroll.

After enrollment, a parent organization sits above the network's Claude Enterprise and eligible Claude Platform organizations and manages their domains, single sign-on, directory sync (SCIM) and related security settings. The Primary Owner should know before approving that enrollment can't be undone.